**Q: What does Netomi expect websites to turn into?**

Asked what a brand's website will look like a few years from now, Netomi President Justin Wexler predicted that the very idea of a website is going to change. For thirty years, he said, the internet has been organized around pages, menus, and journeys that someone designed in advance, and he questioned why every customer should have to navigate the same experience. He imagines something closer to stepping into a video game: a digital world that responds to what the customer is doing, remembers what has happened, and keeps evolving as they explore.